**Q: How would I find out that some other Claude Code managed settings on a machine are overriding our Claude Desktop policy? Third-party deployment.**

Claude Desktop v5.1231.0 (2026-11-10) added a warning for this case on third-party (3P) deployments. When other Claude Code managed settings on a computer override the app's policy there, the warning appears in three places:

- The diagnostic report shows it, together with the fix.
- Local Code sessions show a notice.
- Your OTLP collector gets an event.

Users can see the notice in their local Code sessions, and you can watch for the event at the collector. The diagnostic report is where to look for the fix.